The Google Cloud integration of the Anthropic Python SDK (anthropic-sdk-python) changed in version 1.16.0, released on 2026-10-20. It switched to using the v1 endpoints, and it added the organization endpoint. Both changes were specific to the Google Cloud part of the SDK and shipped together in that release.